The RTMS 5-Minute Preflight Runbook in the partner-built Zoom plugin of anthropics/knowledge-work-plugins sets out three rules for a Zoom RTMS webhook handler. The handler should respond `200` immediately, it should do heavy work asynchronously, and it should verify the webhook signature if a secret token is configured. The runbook explains the emphasis on speed: slow webhook responses can trigger retries and duplicate stream attempts.